**My function returned "72°F and sunny". Can I just paste that into the chat as normal user text so Claude sees it?**

The role is right, but wrap the output in a `tool_result` block. In the Claude Messages API, that block has `"type": "tool_result"`, a `tool_use_id`, and `content` holding what the tool produced. The `tool_use_id` is copied from the `id` of the `tool_use` block it answers, which is the block where Claude asked for the call. If that `id` was `toolu_abc123`, the message is:

```json
{"role": "user", "content": [
  {"type": "tool_result", "tool_use_id": "toolu_abc123", "content": "72°F and sunny"}
]}
```

The field names differ between the two blocks: `id` on `tool_use`, and `tool_use_id` on `tool_result`. The message carrying the result has `"role": "user"`.